**Which Managed Agents turns get traced**

Whether the Claude API emits OpenTelemetry spans for a Managed Agents turn depends on the sampled flag of the request behind that turn. Turning the flag off on a session's requests doesn't silence everything, because a turn triggered by the end of a workflow run is emitted anyway. An unemitted turn also carries forward: if a new message ends it, the turn that comes next goes unemitted too. These rules govern `anthropic.session.turn` and the rest of the turn's spans.